**Q: I'm putting a Zoom virtual agent into an Android app and things keep breaking. Does the Zoom plugin for Claude have anything on Android problems specifically?**

Yes. The partner-built Zoom plugin in Anthropic's knowledge-work-plugins GitHub repository has an Android troubleshooting page, titled "Android Common Issues", under its virtual-agent skill. The file is `partner-built/zoom-plugin/skills/virtual-agent/android/troubleshooting/common-issues.md`.

It covers four issues:

1. A bridge callback that never fires.
2. A link that opens in the wrong context.
3. The deprecated `openURL` path.
4. A campaign that works on web but not on mobile.

Each issue comes with two short points of guidance. The plugin as a whole is a Claude plugin for planning, building and debugging Zoom integrations.